An object whose ID starts with `memver_...` is a memory version: a snapshot of one memory (a small text file, ID `mem_...`) inside a Claude Managed Agents memory store (ID `memstore_...`), a public beta feature. Each mutation of the memory creates one, whether the memory is created, modified or deleted, and the snapshot is immutable. Taken together, a memory's versions form its audit trail and give you the earlier states needed for point-in-time rollback.